**Claude Approvals policy settings that allow unreviewed merges**

A Claude Approvals policy names the approvals a GitHub pull request needs through `seats`. Even when the policy is enforced and the check is required, these can let a pull request merge without human review:

- `seats: 0`
- `seats: 1`, because the author can fill that seat
- a `from` list that admits bots
- a machine user, meaning a user account that a script or an agent drives, which can count as a person
- a `reuse` that keeps seats after a push